**Long Claude Desktop conversations hang for roughly five minutes and then fail, on every attempt. We route through a proxy and an LLM gateway. What's going on?**

That timing matches a proxy that buffers the provider's SSE `ping` events. In Claude Desktop on 3P (third-party), pings can be the only bytes on the connection while the provider works on the summary request that compacts a conversation. When a proxy holds them back, the session sees no bytes and each attempt fails after about five minutes. The failure comes later if you raised `inferenceStreamIdleTimeoutSec`.

Fix buffering by streaming responses through, pings included. Raise `inferenceStreamIdleTimeoutSec` when your provider needs longer before its first output on a large request.